A companion-chat app for language learners adds a review screen for cases raised about its Claude traffic. The developer reuses an admin credential from an older script, and the request for cases comes back forbidden.

The screen calls the Safety Cases API on Claude Platform, and there the moment of key creation decides access. A Console Admin API key (`sk-ant-admin01-...`) must be created while the Safety Cases API is available to the organization. An earlier key gets a 403 when it requests Safety Cases, even though the key itself is valid. The developer creates a new Console Admin API key now that the API is available and resends.

That diagnosis covers requests for Safety Cases. A 403 on a flagged message can have other causes and other messages, so the screen's error handling treats it separately and doesn't assume that a newer key solves it.